**The growing list in a language tutor**

In a Spanish-tutoring app, the developer keeps a list of everything the student and Claude have said and resends it on each call. One missed append, and the next request goes out without the latest exchange.

That bookkeeping belongs to a Messages API agent loop: you maintain the conversation history array and pass it back on every turn. Claude Managed Agents (beta) moves it to the server. A session, which the developer starts from an agent definition, stores the history itself, so the client just sends and receives events. With the Python SDK, a new student message is one event with no earlier turns attached:

```python
client.beta.sessions.events.send(
    session.id,
    events=[{"type": "user.message", "content": [{"type": "text", "text": "How do I order coffee?"}]}],
)
```

Events come back through `client.beta.sessions.events.stream(session.id)`.